A developer's code-review bot nudges Claude Sonnet 5.5 whenever it has been silent for several tool calls. Her first draft keeps nudging indefinitely and strips old nudges from the transcript before the next request to keep it tidy. Both choices need changing.

These nudges are progress-update reminders, sent after tool results as turn-scoped system messages (beta) on the Claude API. Two rules govern them. First, cap the count: if the turn remains quiet after two or three reminders, stop sending them. Claude Sonnet 5.5 can treat frequent harness text after tool results as a possible prompt injection, meaning malicious instructions arriving through content it reads. Second, leave every reminder in the conversation history on later requests. Keeping them in place keeps the prompt cache intact, along with preserved thinking.